**Fetching every tunnel, or only some, in Terraform**

All tunnels matching a listing are fetched when no limit is given to the Anthropic Terraform provider (`anthropics/anthropic`, public beta), and a limit of 0 has the same effect as no limit. To cap the result, a configuration supplies the largest number of items it wants fetched. That number goes in `max_items`, an optional argument of the `anthropic_beta_tunnels` data source. Below, the first block fetches at most 20 items and the second fetches all of them.

```hcl
data "anthropic_beta_tunnels" "capped" {
  max_items = 20
}

data "anthropic_beta_tunnels" "uncapped" {
  max_items = 0
}
```